# Decision guide: should your product offer Linked billing?

Linked billing is a beta feature of Claude Platform OAuth on the Claude API. With it, your customers cover the Claude usage in your product from their own Claude organizations. Four questions settle whether it fits.

**Who are your users?** The feature is a match when most of them are Claude Platform customers who have a Claude organization of their own.

**How does your organization pay Anthropic?** You can offer Linked billing only if you pay Anthropic directly. Prepaid credits qualify, and so does invoiced billing.

**Do you want the charge to go to the customer?** For the requests you mark as customer-paid, Anthropic bills the customer's organization instead of yours, and it applies the customer's rates. The Linked Billing Beta Terms state how customers are charged. Linking does not commit you to billing everything: a customer links to your app once, and afterwards you pick the payer, you or them, request by request.

**Will you cover the requests that cannot be billed to a customer?** Two kinds must be sent as requests you pay for if you want to serve them:

| Case | Example |
| --- | --- |
| The customer's organization can't be billed this way | It is billed through a cloud marketplace (AWS, Google Cloud, or Azure), or it has only a Claude subscription with no Claude API access of its own |
| The endpoint can't bill a customer | Message Batches or Claude Managed Agents |

A product with some traffic of either kind needs a path in which your own organization pays.